Building a health report for all of his company's trusted identity providers, Sergei sees that some of them show nothing about key fetching. He wonders whether an empty entry means that something is broken.

The field in question is `poll_status` on the `anthropic_federation_issuer` data source of the Anthropic Terraform provider (public beta). It gives the live state of Anthropic's JWKS polling, the repeated fetching of an issuer's JSON Web Key Set. The attribute is populated on both single-issuer retrieval and list responses, including archived issuers.

A null value has several ordinary explanations. It is typically null for inline-key issuers, which have no polling. It is also typically null when poll status is temporarily unavailable or when polling has not started yet. Sergei's report should handle null as its own case, and he can check `jwks` to see whether an issuer uses inline keys.